**Q: If I ask Anthropic's `k12-lesson-plan-creation` skill for just a quick math warm-up, the class discussion is the first thing to be trimmed, right?**

It is the reverse. The skill's math guidance gives the Discuss phase at least 10 minutes, and for a short warm-up-style request it tells Claude to shrink the other phases rather than Discuss. The other phases in the sequence are Launch, Explore, Synthesize and Exit Ticket.

Discuss also has content requirements. It must include at least one named student-to-student talk move, with Think-Pair-Share, Turn-and-Talk, partner compare and agree/disagree given as the options. It also needs discourse prompts that are specific, since generic prompts do not meet the requirement.